Hannah leads a platform team that wants managed-agent sessions to run on its own machines. She has begun listing what a worker must do (fetch work, prepare a directory, keep its claim alive, clean up) and asks whether the team has to write all that by hand.

The Anthropic TypeScript SDK composes it in one call, `client.beta.environments.work.worker(...)`. The worker polls the self-hosted environment's work queue. For a claimed session it sets up the workdir and downloads the session agent's skills. It then runs the tools while heartbeating the work-item lease, which is its hold on that piece of work. On exit it force-stops the item, and then it loops back to poll again. The Vercel demo in Anthropic's claude-quickstarts repository shows the worker used as a library, with `.run()` as the long-lived form and `.handleItem()` for a single claimed item.